Every Monday, sales director Hana gets an automated summary of customer supporters who changed employers, and the same two names have shown up three weeks running. She wants the repeats gone. The summary comes from the watchlist skill in the partner-built Common Room plugin (anthropics/knowledge-work-plugins), whose job-change query looks back 90 days, and nothing records when the last run happened. The fix is in the scheduled task's prompt, which can list moves already reported so that later runs skip them. Hana can add the two names there. The wording of the summary follows a rule too: the skill tells Claude to report every champion move as "role started [Month YYYY]", newest first, and never to call one new or recent, because `jobChangeDate` gives the month the role started and detection often comes later.